An airline crew-rostering agent names models in three places in its Claude Messages API request: the main model, a list of backups, and a model that Claude consults for advice. After adding long jobs that report back later, the developer wonders which of them needs to handle that.

All of them do. A request uses async tools if it has the wait tool, a running result, or a late result, and each unsupported model triggers its own 400 error:

| Where the model is set | Error text |
|---|---|
| The request's model | `does not support async tools` |
| A model in the `fallbacks` list | `uses async tools, which that model does not support` |
| The advisor tool's `model` | `cannot be used as an advisor in a request that uses async tools` |

The API returns each error before it calls Claude, and a single unsupported entry in `fallbacks` is enough to fail the request.